**Where the finished output belongs**

The stitch chart for a sweater is finally ready, and the knitting app's developer puts it into the reply to Claude's request to pause. The call that ordered the chart still shows as running. With async tools on the Messages API, the `wait` call and the slow call each get their own `tool_result`. Anthropic's Python loop answers `wait` with status text only: "A result arrived.", "No news. The wait ended after N seconds." or "No call is running."

The chart travels under the slow call's own `tool_use_id`, in the same `user` message, after the results for the current response's calls:

```python
messages.append({"role": "user", "content": [
    {"type": "tool_result", "tool_use_id": wait_id, "content": "A result arrived."},
    {"type": "tool_result", "tool_use_id": chart_id, "content": chart_output},
]})
```

`wait_id` comes from the response being answered, and `chart_id` from the earlier response that started the job.